Single-player AI, as the Claude Academy course "Building Effective Human Agent Teams (Beta)" uses the term, is the way most people work with AI. A person asks the AI to help complete tasks, and the AI acts as a trusty assistant. The course treats this mode as the starting point from which teams move toward multiplayer AI, where humans and agents form a team.